To watch a Claude Platform session interactively and allow or deny its tool calls at a prompt, a developer can use a session viewer built into the Anthropic CLI. It has its own keybindings. A local viewer is available as well through the `--web` flag, subject to URL and lifetime rules specific to it. Both forms come from the beta-prefixed command `ant beta:sessions connect`.